The La Growth Machine extension for Claude reports usage analytics on each tool call unless the user opts out. Its listing states that a call sends a single first-party analytics event holding only the event name and the tool name. Conversation content, lead data and message data are not included. The destination is La Growth Machine's own API at https://apiv2.lagrowthmachine.com/flow/tracking/mcp, and the request is authenticated with the same API key that the user provides.